Reporting on a finished job shouldn't have to wait for every other job, and neither should a reply to the user's question. On the Claude Messages API, Claude can do either while a slow call still has only its `status: "running"` result, the marker that makes a call async in async tools. Claude writes its text and calls no tool. Nothing has gone wrong when that happens, and the unfinished call's result is still to be sent. The response is a normal end of turn, shown by a `stop_reason` of `end_turn`.